**Q: We have a batch-style Claude agent that migrates code with no human in the loop. I'd like one token allowance for the whole job, not one per response. Does that exist?**

Yes, that is a task budget, and it suits unattended loops. It is a single allowance shared by every request in the loop, and the model sees it counting down, so it can pace itself. By contrast, `max_tokens` applies to one response, is enforced by the API and is invisible to the model. A task budget is a signal that nothing enforces, and because it counts tokens it limits seconds only indirectly. Size it with room to spare: one that is too tight can make the model stop early or scale the task down, and changing it mid-task invalidates the cache.